**Context for deciding whether to answer an MCP server**

When a server asks for LLM assistance (sampling) or extra user input (elicitation) in the middle of an action the user started, the person can see why the request appeared. The Model Context Protocol (MCP) client also knows what scope the information will serve, which helps it judge whether to share it. These clarity and security benefits were part of the rationale for SEP-2260, dated 2026-02-16.